Refusing an overlong search query instead of shortening it moved the gap between two models by 1.0 point, which Anthropic judged not a measurable change (95% interval 0.8 smaller to 2.8 larger). On 43 research tasks run November 6 and 7, 2026, the deficit was 0.9 points when queries were cut and 1.9 points (0.0 to 3.7) when they were refused. An earlier run on November 3 had found 1.9 points on 44 tasks. The trailing model was pre-release Claude Fable 5.2 at `high` effort, measured against Claude Opus 5.5 on DeepResearch Bench II.